`max_jwt_lifetime_seconds: 86400` is the setting that Azure managed identity workloads require on their Anthropic federation issuer before they can exchange Microsoft Entra tokens for Claude API access tokens. Three Azure behaviors explain the number. Managed identity tokens are issued with up to 24 hours between `iat` and `exp`. Each resource's token is cached for that window. No mechanism exists to force an early refresh. The cost of accepting such tokens is that an Entra token that leaks can be exchanged for a longer period.